Sofia's Java agent loops through dozens of tool calls while migrating a codebase, and the conversation keeps growing. Her workaround stops the loop, trims the history by hand and starts a new loop.

The tool runner in the Anthropic Java SDK, the helper that runs that tool-calling loop, gained a method for this in version 2.64.0, released on 2026-09-18: `compactBeforeNextTurn()`. She can upgrade and call it on the tool runner where she wants compaction ahead of the next turn.

One change in the same release could surface during the upgrade. The client began rejecting tool and output classes that cannot be instantiated, so Sofia should check that hers can be. Version 2.64.0 also added `BetaRunnableTool`. For rate limits it added `group` with `display_name` and deprecated `group_type`, so code reading `group_type` should move to `group`.